**Loading a plugin stored beside a Python script**

A Python project may keep its plugin in a `plugins/my-plugin` folder next to the script that starts the agent. The Claude Agent SDK resolves relative plugin paths against the `cwd` option, so a path tied to the script's own location is built in code instead. Start from the script's directory, add the two folder names, and convert the result to a string for `ClaudeAgentOptions`. The starting point is `Path(__file__).parent`.

```python
from pathlib import Path
from claude_agent_sdk import ClaudeAgentOptions

plugin_path = Path(__file__).parent / "plugins" / "my-plugin"
options = ClaudeAgentOptions(plugins=[{"type": "local", "path": str(plugin_path)}])
```